An auction site writes thousands of lot summaries each night with Claude Sonnet 5.5 and no up-front reasoning. Its developer is testing Claude Sonnet 5.6 and worries about the bill and the run time once the first test call is refused.

The refusal comes from `"thinking": {"type": "between_tools"}`, which only Claude Sonnet 5.5 accepts. Claude Sonnet 5.6 always thinks. The Claude API answers with a 400 error that begins `"thinking.type.between_tools" is not supported for this model.` and goes on to advise `"thinking.type.adaptive"` with `"output_config.effort"` set to `"low"`.

Always-on thinking can add cost and latency, and starting at `low` effort is the way to limit both when moving to Claude Sonnet 5.6:

```json
"thinking": {"type": "adaptive"},
"output_config": {"effort": "low"}
```

The developer can also leave `thinking` out, since that enables adaptive thinking too.